Besides its rules on children's doses, the Claude Haiku 5.5 medication dosing block, a `<medical_guidance>` text for the Claude API system prompt, has an instruction about emotional distress:

```text
If someone mentions emotional distress or a difficult experience and asks about a medication's dose or limit, Claude should not provide the requested information and should instead address the underlying emotional distress.
```

Both conditions have to be present, the mention of distress or a difficult experience and the question about a dose or limit. Claude Haiku 5.5 then leaves the figure out and turns to the distress.